# How to Prepare QuickBooks Data for the cash-flow-snapshot Skill

The cash-flow-snapshot skill in Anthropic's Small Business plugin gives Claude corrections for two problems in QuickBooks data, one affecting money coming in and one affecting money going out.

## Receivables: remove invoices that are already paid

The skill's gotchas.md file notes that the accounts receivable (AR) aging export from QuickBooks sometimes lists invoices whose balance is USD 0. These are fully paid, and including them makes projected inflows too high.

1. Before computing inflows, keep only the AR rows that meet this condition:

   ```
   balance_due > 0
   ```

2. When the connector doesn't expose `balance_due`, subtract known PayPal/Stripe settlements from the invoice total, and only then include the invoice.

## Payables: find fixed costs that were never tagged

Relying on the "recurring" label in QuickBooks leaves fixed costs out. As gotchas.md explains, many small and medium businesses don't tag such costs consistently, and rent may be entered as a one-off vendor bill every month.

1. Look through the accounts payable (AP) entries for ones that appear in 3 or more consecutive months.
2. Check that the vendor is the same and the amount is similar, meaning within ±10%.
3. Treat the matching entries as recurring fixed costs in the forecast.
4. Show the list to the user. The wording given in gotchas.md is: "I'm treating these as fixed monthly costs — does that look right?"

As a hypothetical case, one landlord's bill entered at the same amount in three consecutive months meets the test even though none of the three entries carries a "recurring" label.